`CLAUDE_CODE_SKIP_PROMPT_HISTORY` is an environment variable that serves as an intentional opt-out for ephemeral scripted Claude Code sessions. A session started with it set gets no transcript and no prompt history, so it won't appear in `--resume`, `--continue`, or up-arrow history. Claude Code confirms this with a notice, which needs no action if you set the variable on purpose:

```text
Transcript saving is off — CLAUDE_CODE_SKIP_PROMPT_HISTORY is set · --resume will not find this session; if unintended, unset it and restart
```